**We rolled out `CLAUDE_CODE_ENABLE_FEEDBACK_SURVEY_FOR_OTEL` to all our machines. I filtered survey events for `enabled_via_override = "true"` and got nothing. Did the rollout fail?**

Check the type in your filter before concluding that. On Claude Code's `claude_code.feedback_survey` OpenTelemetry event, `enabled_via_override` is emitted as a Boolean and not as a string, so compare it with `true`, without quotes.

The attribute is `true` when `CLAUDE_CODE_ENABLE_FEEDBACK_SURVEY_FOR_OTEL` is set. It is present on `session` survey events, meaning those with `survey_type` `"session"`, the "How is Claude doing?" rating prompt. You picked the right attribute for the job: filtering on it is the way to confirm that the override is applied across a fleet.